**Q: One of our Claude API telemetry destinations is disabled. As I understand it, I can still send it a test span, and doing so won't switch it back on or alter its recorded delivery results. Have I got that right?**

You have. In the Claude API's beta Telemetry Destinations endpoints, a disabled OpenTelemetry destination can be tested too, with `POST /v1/organizations/telemetry_destinations/{destination_id}/test`.

The test leaves three things as they were: the destination's configuration, its `state` (whether it is enabled or disabled) and its `delivery_health` (the most recent delivery results that the API records). A successful test therefore doesn't enable the destination, and a failed one doesn't show up in `delivery_health`.